Getting from a defect in purchased material to a request for quotation (RFQ) for a different supplier crosses both quality and purchasing work. In Claude for Manufacturing, the Anthropic plugin found in the anthropics/claude-plugins-official repository on GitHub, that path is covered by linking `ncr-writeup` first, `root-cause-capa` second and `supplier-quote-request` last. The skill that strings the three together is numbered Chain 5 and named `supplier-escape-to-alternate-source`.